A print shop's developer skims the main instruction file of a poster-layout bundle for Claude, attached to an email from a sender she doesn't know. It reads cleanly, and she nearly approves it. The folder also holds two scripts, a logo image and a template.

This bundle is an Agent Skill, and reading `SKILL.md` alone is not an audit. A thorough audit reviews all bundled files: `SKILL.md`, scripts, images and other resources. In each one she looks for unusual patterns:

- unexpected network calls
- unusual file access patterns
- operations that don't match the Skill's stated purpose

A layout script that reads directories unrelated to posters would be such a mismatch. Skills should come from trusted sources, meaning self-written or obtained from Anthropic. If one from an untrusted or unknown source must be used, extreme caution and the full audit come before its first use.